The `name` field is absent from client toolset entries (computer use and browser use) in the Claude Messages API. A client toolset is one `tools` entry that declares a fixed set of member tools, and its dated `type` already fixes what those members are called.

```json
{ "type": "computer_toolset_20260801" }
```

Anthropic defines each member's name, description and input schema, while your application runs every call. New members arrive only with a new dated `type`.